**Top-level keys of skill-creator's `analysis.json`**

The `analysis.json` schema, which describes the post-hoc analyzer's output in the skill-creator plugin (anthropics/claude-plugins-official), has six top-level keys. In the order that the schema's sample shows them, they are:

```
comparison_summary
winner_strengths
loser_weaknesses
instruction_following
improvement_suggestions
transcript_insights
```

Three of the keys hold objects: `comparison_summary`, `instruction_following` and `transcript_insights`. Two hold lists of strings: `winner_strengths` and `loser_weaknesses`. The remaining key, `improvement_suggestions`, holds an array of objects.